Session state is the only place that anthropics/commerce-agents looks for data when it fills in a component whose arguments are still arriving, and the work is done synchronously. Seven functions handle it. `merchant_agent/enrichment.py` contains `partial_metrics`, `partial_digest`, and `partial_change_preview`, while `shopping_agent/enrichment.py` contains `partial_products`, `partial_comparison`, `partial_plan`, and `partial_guide`. The commerce-ui-tools skill calls these the partial hooks.